Sometimes the requested model is missing from `usage.iterations` altogether, a `fallback_message` entry is present, and `content` has no `fallback` block to mark a handover. On the Claude API with server-side fallback (beta), this combination means that the requested model didn't run on this turn. A fallback model had answered earlier in the conversation, so the new request, which set `fallbacks`, was sent directly to it. The mechanism responsible is named sticky routing.